A customer-support chatbot team deploys happily from GitHub Actions. One day a developer adds a new workspace and a second service account to the Terraform configuration that the workflow applies, hoping the pipeline will create them too.

The workflow's credential doesn't reach that far. It authenticates through a Workload Identity Federation rule, which lets a run act as a service account, and this rule has `oauth_scope = "workspace:developer"`. With the Anthropic Terraform provider on the Claude API, that scope lets the workflow manage resources inside the workspace. It can't manage organization resources such as workspaces, service accounts, federation issuers and federation rules.

Those need an organization credential. An organization admin can apply them at a terminal after `ant auth login --profile admin --scope org:admin`. Alternatively, a federation profile works if its rule grants `org:admin` and targets a service account whose `organization_role` is `admin`.